**Q: I've heard Claude for Manufacturing's Fusion connection only works with the desktop app, while NetSuite can both read and write. Correct?**

Correct on both points. The known-systems registry in the plugin's `custom-connector` skill lists both as Tier 1 on its access ladder and marks them as supported connectors. Autodesk Fusion is a first-party integration that works with the desktop app only. Oracle NetSuite is reached through a vendor-native read-write MCP server. The registry adds a caution for NetSuite: it is heavily customized per account, so you should expect custom fields when working with a given company's data.